`/analyze-option-vol`, the option volatility command in the LSEG Financial Analytics Plugin, runs as a workflow of six numbered steps. Step 1 gathers input from the user. Step 2 generates the volatility surface. Step 3 discovers option templates for the underlying asset, and step 4 prices the option. Step 5 computes realized volatility from historical prices. Step 6 synthesizes the results into a report.